Connecting a new AI tool to a distributor's twenty-year-old inventory system was supposed to take a fortnight. Systems engineer Bartholomew now thinks it will take months, and the trial cannot start on the original plan. Anthropic's Enterprise AI Transformation Guide warns that integration complexity with legacy systems frequently exceeds initial estimates.

The guide advises building in technical flexibility. If necessary, a team starts with manual handoffs between AI and existing systems, meaning that people carry the work from one to the other, and then automates the connections as it proves value. The principle is stated directly: "Perfect integration shouldn't block initial learning." Bartholomew can let the pilot begin with staff moving information between the AI tool and the inventory system by hand, and build the automated links once the pilot has shown its worth.